Film-festival subtitles come in bursts, and the developer of a subtitle-translation service wants to quote organizers a fair fee. Every request to Claude Opus 5 repeats the same long style guide, and none of the work is urgent. Her quotes so far rest on discount percentages that a colleague recited from memory.

The figures she needs are on the Claude Platform Pricing page, https://platform.claude.com/docs/en/about-claude/pricing, which holds the full price list, batch discounts and prompt caching rates included. For Claude Opus 5, Batch API requests cost 50% less on input and output. A cache read costs $0.50 per million tokens, a 5-minute cache write $6.25 and a 1-hour cache write $10, against $5 for base input. Cache reads are priced differently from one model to another, so if she moves to Claude Opus 5.6 she should look up that model's rates on the same page.